**Q: The party just grew from 15 to 25 people, and Claude already saved my recipe note. Start over?**

No need. Claude can revise a note it saved to Apple Notes when the details shift. Continue the conversation in Claude for Desktop on your Mac, where the "Read and Write Apple Notes" extension does the writing, and describe the change:

"Sarah just texted that it's 25 people now. Update my Notes with 1.5x quantities for both the recipe and shopping list."

Claude adjusts the amounts in the recipe and in the shopping list. Naming both parts, as that prompt does, tells Claude exactly what to rescale, and giving the multiplier sets how much.